**`thinking` block presence is decided per request**

A `thinking` block in a Claude API response holds reasoning, and in a tool loop its presence is settled one request at a time. On models that support thinking with tool use, such as `claude-opus-5-6`, Claude determines the need again for each request. The block can therefore be absent ahead of the tool call, absent after the tool result, or both. Extended thinking (deprecated) is the type that always thinks before the first call. Inspect the response for `thinking` blocks to confirm whether Claude thought.